A travel guide app asked Claude for a paragraph about each of 8,000 landmarks in one bulk job. The results arrived, but the developer saved each whole result object, so the content table holds nested JSON where prose should be.

In Claude's Message Batches API, a result whose type is `succeeded` holds the response message at `result.result.message`. The message's `content` is a list of blocks, and the words sit in the blocks of type `"text"`. In the TypeScript SDK:

```typescript
for await (const result of await client.messages.batches.results(
  messageBatch.id,
)) {
  if (result.result.type === "succeeded") {
    for (const block of result.result.message.content) {
      if (block.type === "text") {
        console.log(`[${result.custom_id}] ${block.text}`);
      }
    }
  }
}
```

Two checks do the work: one confirms that the request succeeded, and the other confirms that a block is text before `block.text` is read.